**What did the Claude Code VS Code extension gain in 2.1.325? I work over SSH a lot, if that matters.**

Version 2.1.325 added three features to the extension. Prompt suggestions now appear wherever the terminal shows them, and Tab accepts the suggested next prompt. Setting `promptSuggestionEnabled: false` in Claude Code's settings.json turns them off. There is also a Console sign-in that creates no API key.

The third applies to your setup. In SSH, WSL and container windows, signing in to an MCP server from the panel now offers a field where you paste the redirect URL.